The `view` parameter of `client.beta.memory_stores.memories.list` decides whether a listing of a Claude Managed Agents memory store (public beta, text files kept across sessions) includes the text of each memory. Its default, `"basic"`, returns metadata only. Setting it to `"full"` adds `content` to each item. In the Python SDK:

```python
for m in client.beta.memory_stores.memories.list(store.id, path_prefix="/", view="full"):
    if m.type == "memory":
        print(m.content)
```